**Switching from the ephemeral to the persistent workflow (MCP SEP-2322)**

SEP-2322 (Multi Round-Trip Requests, Final, created 2026-02-03) defines two Model Context Protocol workflows: ephemeral, where the server accumulates no state, and persistent, which uses Tasks. A tool can combine them. If it needs input before it can even start but must do persistent processing later, it begins ephemerally and creates a task once the input arrives. The server then stores nothing until it has the information required to begin processing. The current specification is authoritative for any later changes.